`organization_type_not_supported` is an error on spend limit lists that the Anthropic CLI (`ant`) added in version 1.41.0, released on 2026-10-14. The list spend limits endpoint itself had arrived earlier, in version 1.38.0 on 2026-09-30. Version 1.41.0 also added telemetry destinations to the Admin API, together with a telemetry destination test endpoint.